**Does order matter when verifying a Claude ID token manually?**

*I know the pieces (keys, header, signature) but not the sequence. No library picks the key for me.*

For Sign in with Claude (beta), the header names the algorithm (`alg`) and the signing key (`kid`). Work through these steps in order:

1. Fetch the keys from the discovery document's `jwks_uri`.
2. Reject any `alg` other than the **ID token signing algorithm** on your app's **Settings** tab in the Claude Console. During an algorithm switch, accept ES256 and RS256.
3. Select the key whose `kid` and `alg` match the header.
4. With no match, fetch the keys again, because they rotate.
5. With still no match, reject the token.
6. Verify the signature with that key, using a cryptography library for your language.

Check the token's claims afterward.